A wedding-planning platform runs staging and production in separate workspaces. The developer has a server ready to hear when long agent sessions change state, but doesn't know where to tell Anthropic its address, or whether one registration covers both.

This calls for a Claude Managed Agents webhook endpoint (beta on the Claude API and Claude Platform on AWS, header `managed-agents-2026-04-01`). Endpoints are registered in the Claude Console on the Webhooks page, at `platform.claude.com/settings/webhooks?workspace=default`.

Each endpoint belongs to one workspace. Before adding it, select the intended workspace in the Console's workspace picker. For the wedding platform, that means choosing the production workspace and registering an endpoint there, then switching the picker to staging and registering another endpoint for that workspace.